**Decision guide: branch points in the brand-voice-enforcement skill**

The brand-voice-enforcement skill in Tribe AI's Brand Voice plugin for Claude Cowork gives Claude a rule for each of these situations.

**Is this the right skill?** It is when someone wants content with brand voice applied, as in "draft a proposal", "write a Slack message", "create a pitch deck" or "make this sound like us". Creating guidelines from scratch goes to guideline-generation instead, and finding brand materials goes to discover-brand.

**Were no guidelines found?** Claude is to wait until the user provides some. The user is offered `/brand-voice:discover-brand` to find brand materials across platforms, `/brand-voice:generate-guidelines` to build guidelines from documents or transcripts, or the choice of pasting guidelines or pointing to a file.

**Is the content complex or long-form?** The skill delegates it to the content-generation agent, defined in `agents/content-generation.md`.

**Is the content high-stakes?** It goes to the quality-assurance agent, defined in `agents/quality-assurance.md`, for validation.

**Does the request conflict with the guidelines?** Claude is to explain the conflict, recommend a course and let the user follow the guidelines strictly, adapt for context, or override. Adapting, with an explanation of the tradeoff, is the default.

**Does the content touch an open question?** Open questions are unresolved brand positioning decisions that were flagged during guideline generation and stored in the guidelines under an "Open Questions" section. The skill has Claude note the overlap and apply the agent's recommendation from that open question unless the user specifies otherwise. If the question significantly affects the content, Claude is to suggest resolving it.